A music festival's scheduling agent in Claude Managed Agents was tuned on Claude Opus 4.8 with `speed: "fast"`. The organizers like its output and want the same model. Their developer plans to drop the speed option with a minimal update and expects that to be the whole job.

More is involved. Fast mode was removed for Claude Opus 4.8 on November 30, 2026, and requests to `claude-opus-4-8` with `speed: "fast"` began to return an error. Keeping the agent on that model takes three steps:

1. Update the agent with a `model` object that leaves out `speed`.
2. Repeat in that same object every setting to be kept.
3. Put the result to use. The update creates a new agent version, and using that version takes the same changes as when a model is retired.

Each agent that sets `speed: "fast"` on Claude Opus 4.8 needs this update.